To see which Google Merchant Center products are pending, demoted or disapproved, a user can get a list organized by issue. Each group states how many products are affected and what the fix is. In Windsor.ai for Shopping Feeds, a plugin listed in the Claude marketplace, the command that produces this list is:

```
/feed-issues
```